# Decision Guide: Context Inclusion in MCP Sampling

Sampling is the Model Context Protocol (MCP) feature, introduced in the November 2024 spec, that lets a server ask its client for a model response with `sampling/createMessage`. The `includeContext` param of that request controls context inclusion. This guide sets out what SEP-1577, "Sampling With Tools", decided about it.

**Does a client have to support context?**
No. SEP-1577 made context support explicitly optional, which lowers the complexity of a client and encourages context-free sampling implementations. The reasoning was that context inclusion had an ambiguous definition. That made full sampling support tricky to build and may have been one cause of low client adoption. A client that does support context signals it with `clientCapabilities.sampling.context`.

**Which value should a server send?**
`"none"` is the only value that escapes the soft deprecation. `"thisServer"` and `"allServers"` are fenced behind the context capability, and servers SHOULD avoid them, since they may be dropped in a future spec release.

**Must a client without the capability reject `"thisServer"` or `"allServers"`?**
The final SEP does not require it. A rule saying that `sampling/createMessage` MUST throw an error for those two values when `clientCapabilities.sampling.context` is missing was struck out. A server therefore cannot rely on an error to learn that the client lacks context support.

**How far can SEP-1577 be relied on?**
It is a Standards Track proposal by Olivier Chafik, created on 2025-09-30, with Final status. It is preserved as a historical record of the accepted design and omits whatever changed in the protocol afterwards. For binding requirements, consult the current MCP specification and its changelog.